# The Apollo enrich-lead skill: an overview

The enrich-lead skill belongs to the Apollo plugin for Claude Code and Cowork, a partner-built plugin kept in the GitHub repository anthropics/knowledge-work-plugins. Its definition file is partner-built/apollo/skills/enrich-lead/SKILL.md. Its purpose is instant lead enrichment, which means turning a small piece of identifying information into a complete profile. The user supplies a name, company, LinkedIn URL or email, and receives a full contact card with email, phone, title, company intel and next actions.

The skill is marked `user-invocable: true`, so a person can start it directly by typing `/apollo:enrich-lead` and an identifier. Its argument hint reads "[name, company, LinkedIn URL, or email]". The skill lists five sample invocations, each in a different form:

```
/apollo:enrich-lead Tim Zheng at Apollo
/apollo:enrich-lead https://www.linkedin.com/in/timzheng
/apollo:enrich-lead sarah@stripe.com
/apollo:enrich-lead Jane Smith, VP Engineering, Notion
/apollo:enrich-lead CEO of Figma
```

These cover a name at a company, a LinkedIn profile URL, an email address, a name with title and company, and a title and company with no name.

Whatever the form of the input, the skill lays out five steps in a fixed order. It tells Claude to parse the input, enrich the person, enrich that person's company, present the contact card, and finally offer next actions. The last step hands the decision back to the user, who is asked to choose among four options: saving the person to Apollo, adding them to a sequence, finding colleagues, or finding similar people who hold the same title or seniority at other companies.